SSO is recommended for any organization that uses MCP tunnels on Claude Platform, a feature in research preview. The Claude Console is where tunnels, federation rules and service accounts are managed. With SSO enabled, the session controls of the organization's identity provider are enforced on the admins who are able to change those resources.